**I've been in sales ops a long time, and every vendor claims proprietary data. What does Onfire say is in theirs? I read that it even picks up signals from anonymous posters.**

You read correctly, at least by Onfire's own account. Onfire's listing on the Claude marketplace names four kinds of proprietary external data. The first is the public footprint of 50M+ engineers. The second is community and event activity. The third is granular technographics, meaning detailed data on the technologies that companies use. The fourth is real-time buying signals, which the listing says include "users posting anonymously." Onfire says its Account Intelligence Graph combines this external data with a customer's own first-party data, such as CRM records and trial signups.